**Q: I want to stop Web Fetch from opening one domain, but the tool picker in the Enterprise Admin Console has nowhere to type a site. Should I just pick `WebFetch`?**

Don't, since choosing `WebFetch` in the picker removes Web Fetch for every site. The picker doesn't take a site.

For Claude Desktop on third-party (3P), add a single-site entry such as `"WebFetch(domain:example.com)"` to `disabledBuiltinTools` by importing your full configuration as JSON with the entry included. That method is the one to use in both the in-app configuration window and the Enterprise Admin Console. In the console, the import replaces your configuration, so start from the current configuration and add the entries to it.